A student in a systems course has heard of a tool that confines commands and wants to try it from a terminal tonight. She needs the install line and a first command.

Anthropic Sandbox Runtime is an npm package, installed globally:

```bash
npm install -g @anthropic-ai/sandbox-runtime
```

The package is a standalone sandbox implementation that works both as a CLI tool and as a library. On the command line, she sandboxes a command by passing it to `srt`:

```bash
srt "curl anthropic.com"
srt "cat README.md"
```

In the README's demonstration, both of these succeed, while `srt "curl example.com"` prints "Connection blocked by network allowlist" and `srt "cat ~/.ssh/id_rsa"` fails with "Operation not permitted". The first pair shows permitted network and file access, and the second pair shows each kind of restriction blocking a command.